A backend developer expected a dependency report from Claude at 8:00 AM, and at 9:30 nothing has arrived. He can't tell whether the job broke, is stuck on a question, or never began.

In Claude Desktop on third-party (3P), the report is a scheduled task, a prompt saved with a schedule. The **Scheduled** pages in the Claude and Code tabs, and each task's own page, show the status of the latest run, so he doesn't need to open the run. Statuses include **Last run failed, will try again**, **Needs input**, **Waiting for you to sign in**, and **Didn’t run**.

If he sees **Waiting for you to sign in**, he signs in again. Where users sign in to a gateway, inference provider, or bootstrap server, runs wait while the sign-in has expired and start after the user signs in.